**Is prompt caching limited to Anthropic's own API? We run Claude through Amazon Bedrock and Microsoft Foundry, and I'd assumed we couldn't use it.**

You can use it on both. Prompt caching, which cuts processing time and cost by reusing a previously processed prompt prefix, is available through the Messages API for all models on these platforms:

- Amazon Bedrock
- Amazon Bedrock (bedrock-runtime)
- Claude Models on Google Cloud (Google managed)
- Microsoft Foundry

On all four, the Messages API status for prompt caching is available, with no beta label. Messages API caching is opt-in, so a request enables it with `cache_control`, placed either at the top level or on individual content blocks.